Operator-level authority is what text gains inside a mid-conversation system message, a `role: "system"` entry added to `messages` in the Claude Messages API after the conversation begins. Models that support the feature, such as Claude Opus 5.6 and Claude Haiku 5.5, treat system content as operator instructions and follow it. The role is therefore the wrong container for untrusted material. Never place raw tool output, retrieved documents or web content directly in one, because that outside text would be promoted to an instruction from the operator.